**Q: Porting a service that sets `fallbacks` on its requests over to Claude in Amazon Bedrock. Keep it, or rewrite?**

Rewrite that part. The `fallbacks` parameter turns on server-side fallback, and server-side fallback is one of the features not available on Amazon Bedrock's `bedrock-mantle` endpoint, which serves the Messages API at `/anthropic/v1/messages`.

Fallback behavior is still possible on Bedrock. The supported route is the client-side fallback pattern, in which the fallback is handled on your side of the API call and not by the server. Remove `fallbacks` from the requests you send to `bedrock-mantle` and implement the client-side pattern in its place.